Before automating onboarding or offboarding with the Claude Admin API, check the organization type, since the two types start from different examples. Claude Console administrators export an access token as `ANTHROPIC_AUTH_TOKEN`, unset `ANTHROPIC_API_KEY`, and run the standard member and invite calls. That recipe is not the one for Claude Enterprise, which also has its own set of organization roles, including owners and a primary owner. For invitations and member additions, changes or removals there, the samples to follow are those under User management.